**Does `ListAutoPaging` need a batch ID?**

*`Get` and `Cancel` both take a context, an ID and a params struct, so I assumed listing Claude message batches in Go follows that shape. Which ID do I pass?*

None. `ListAutoPaging` on `client.Messages.Batches` enumerates batches, so it takes just two arguments: the context and an `anthropic.MessageBatchListParams` struct.

```go
iter := client.Messages.Batches.ListAutoPaging(ctx, anthropic.MessageBatchListParams{
    Limit: anthropic.Int(20),
})
```

`Limit` is filled in with the SDK's `anthropic.Int` helper, which wraps the number, as in `Limit: anthropic.Int(20)`. The IDs come out of this call: each `iter.Current().ID` inside a `for iter.Next()` loop is one you can then hand to `Get` or `Cancel`. Check `iter.Err()` when the loop ends.